Months ago, a subtitle-proofreading service got Anthropic's sign-off for the ID that it sends with its Claude requests. This week a new hire ran through setup again, a fresh ID appeared, and her pull request swaps the old value for the new one.

The pull request should be closed. The service is on the Claude Platform path for Enterprise Frontier Safeguards (EFS) where one user profile covers the whole application, which applies when the platform answers No to the question about its end users and holds the key and bucket. That path needs one user profile approved for the whole application. When a profile already has that approval, the team keeps using it, even if setup creates another one.

The `anthropic-user-profile-id` header should keep carrying the ID of the profile that was approved earlier, used only with the service's own key and bucket.